**Retry button on an incomplete skill or plugin scan**

**Retry** is a button that can appear in the banner of a skill or plugin whose security scan didn't complete in a Claude Enterprise organization. Selecting it scans the skill or plugin again. It applies to the "couldn't finish" result, in which the item is marked **Not reviewed** and can't be used. The button is an option only where the banner displays it.